**Question:** I ran the Claude Cookbook tool search notebook, and the weather numbers change every time. Which weather service is it calling?

**Answer:** None, since the data is mocked. The Python recipe "Tool search with embeddings" (November 24, 2025) uses a `mock_tool_execution(tool_name, tool_input)` function for demonstration only. It branches on the tool name and returns a JSON string built with `json.dumps`, often from random values. This is its weather branch:

```python
def mock_tool_execution(tool_name: str, tool_input: dict[str, Any]) -> str:
    if tool_name == "get_weather":
        location = tool_input.get("location", "Unknown")
        unit = tool_input.get("unit", "fahrenheit")
        temp = random.randint(15, 30) if unit == "celsius" else random.randint(60, 85)
        conditions = random.choice(["sunny", "partly cloudy", "cloudy", "rainy"])
        return json.dumps(
            {
                "location": location,
                "temperature": temp,
                "unit": unit,
                "conditions": conditions,
                "humidity": random.randint(40, 80),
                "wind_speed": random.randint(5, 20),
            }
        )
```

Further `elif` branches cover tools such as `get_forecast`, `get_timezone` and `get_air_quality`. In a real application, these tool executions would call actual APIs or services.